**`toggleMcpServer()`: what disabling does**

`toggleMcpServer()` is a `Query` method in the TypeScript Agent SDK. Disabling an MCP server with it disconnects the server and removes its tools from the session. Two kinds of server depend on the Claude Code version:

- For a stdio, SSE, or HTTP server added mid-session with `setMcpServers()`, removing its tools requires v2.1.285 or later.
- For an in-process server created with `createSdkMcpServer()`, disconnecting it and removing its tools requires v2.1.286 or later, whether it was passed in `mcpServers` or with `setMcpServers()`.